**Q: Say a nightly Claude Mythos 5 job sends 2 million tokens and gets 200,000 back. What does that cost, and does batching only discount the prompt side?**

Claude Mythos 5 is priced at $10 / MTok for input and $50 / MTok for output, where MTok means a million tokens. At those base prices, your 2 million input tokens come to $20 and the 200,000 output tokens come to $10, for $30 in total. The Batch API discount is not limited to prompts: it takes 50% off both input and output. Sent through the Batch API, the same job costs $10 for input and $5 for output, or $15. These prices match Claude Fable 5, which is the same model.